**Q: What's the URL for archiving an MCP tunnel? A colleague sent me to the Claude Console, but we have separate staging and production workspaces and I'm unsure whether that matters.**

Use `platform.claude.com/workspaces/default/resources/mcp-tunnels`, the Console's MCP tunnels page. The workspace does matter: a tunnel is workspace-scoped and belongs to whichever workspace was selected when it was created. If yours was created in staging, choose staging in the sidebar's workspace picker. Then open the tunnel's row menu and select **Archive**, which requires your organization's admin role.

With two workspaces in play, verify the picker and the tunnel name first. Archiving cuts off new connections to the tunnel immediately and is permanent. MCP tunnels, which route traffic to MCP servers in your private network, are in research preview on Claude Platform.